You ran `drop_block_probe.py --stream` to replay captured Claude conversations, and no "why:" line appeared. That is no sign of a healthy history. The line is filled from a response header that streamed responses can lose, and a partner cloud's proxy may not pass it along either. A preserved-thinking break can therefore exist with no diagnosis attached, so detect breaks by diffing consecutive requests. The header in question is `anthropic-thinking-prefix-mismatch`, which Anthropic has not published.